# `--stored-auth-only`

`--stored-auth-only` is the MCP Inspector CLI flag for CI runs against an MCP server that needs OAuth. It never starts interactive OAuth, never starts step-up (re-authorization for additional scopes), and never opens a browser. If the token store that the Inspector's clients share holds a token, the CLI uses it. Otherwise the command fails immediately.

```bash
mcp-inspector --cli "$URL" --transport http --stored-auth-only --method tools/list
```